A release manager looks up an old deployment prompt in Claude Code, planning to change the version number before sending it. She presses `Enter` on the match and it runs at once, old number included.

The key chosen at the end of a search decides what happens. In the classic renderer's inline reverse history search, opened with `Ctrl+R`, `Enter` accepts the match and executes it immediately. To accept the match and keep editing, she should press `Tab` or `Esc`. `Esc` therefore accepts the match in this search and does not cancel it.

Cancelling uses other keys. `Ctrl+C` cancels and restores her original input, and `Backspace` on an empty search also cancels. These keys describe the classic renderer; in fullscreen rendering, `Ctrl+R` opens a dialog with different key behavior.